# Handoff Memo: Who Does What with Claude Tag Bundles

**To:** the engineer taking over our Slack automation
**About:** the split between claude.ai and the Claude Tag API

You are inheriting a pipeline that gives teams their tools through Claude Tag Bundles. A Bundle puts access under a single name: connectors, repositories, plugins, credentials, and domains are typical contents, and instructions for Claude are optional. Once a Bundle is attached to a Slack channel or workspace, Claude can work with those tools in that place. Every such attachment is a Bundle target.

**Work done in claude.ai.** Organization owners and Claude Tag admins can create Bundles there. They can delete a Bundle only there, so send removal requests to one of them.

**Work done through the API.** The pipeline can attach and detach a Bundle, which covers both granting a team its tools and taking that access back from a channel or workspace. It can also edit parts of an existing Bundle, including these:

- Instructions for Claude
- GitHub repositories
- Plugins that the Bundle loads
- Credentials for outside services
- Allowed and blocked domains

**Access you need.** The Claude Tag API is a beta, with the header `experimental-claude-tag-2026-10-21`, and it is limited to Claude Enterprise organizations. Put an Enterprise Admin API key in `ANTHROPIC_API_KEY`. Jobs that only look things up need the `read:claude_tag` scope, and jobs that attach, detach, or edit need `write:claude_tag`.

**One caution.** Channel members can use a channel's Bundles through Claude, so attach sensitive ones to private channels only.

**An alternative.** A team that already uses Terraform can manage Claude Tag with Terraform.